An admin screen for a moving company will let operations staff set up quoting assistants on Claude Managed Agents. The front-end developer has to know which inputs to draw and which to mark with a red asterisk.

The form maps onto the agent object, the persisted configuration created at `POST /v1/agents`. It has nine fields:

- `name` (string, required)
- `model` (string or object, required)
- `system` (string)
- `tools` (array)
- `mcp_servers` (array)
- `skills` (array)
- `description` (string)
- `multiagent` (object)
- `metadata` (object)

Only `name` and `model` get the asterisk, and the other seven can be left out. A staff member who fills in nothing else produces a complete request:

```json
{"name": "Local move quoter", "model": "claude-opus-5-6"}
```

One validation rule is worth adding for the `skills` input, since that array accepts at most 500 skill references.